Users of a spreadsheet-modelling assistant on Claude Opus 5 have a "think harder" button. Pressing it changes the top-level `effort` setting on the next Claude API request, and the cached conversation is lost each time, because a top-level `effort` change invalidates the messages cache.

Per-message effort avoids that loss. Under the beta `mid-conversation-output-config-2026-07-01`, whose availability depends on the platform, the app appends a `role: "system"` message with empty content and an `output_config`:

```json
{"role": "system", "content": [], "output_config": {"effort": "<effort level>"}}
```

The new effort applies to later turns, and the cached messages stay valid. The app should add it after everything already sent and keep it there. Timing matters in tool loops: when the change is placed after a turn made up only of `tool_result` blocks, it waits for the next user turn with new input.